**Choosing a credential for Linked billing requests on Claude Platform**

Linked billing lets an operator's app bill Claude usage to a customer's own Claude organization. It is part of Claude Platform OAuth, a Beta Service: prerelease software whose endpoints, parameters and behavior can change during the beta, and which might not be suitable for production use. An operator has two ways to authenticate a request that bills a linked customer, and the choice depends on where the calling code runs.

*Does every request that bills customers come from your own back end?* Bill customers as your operator service account. Per-customer credentials add nothing that you need in this setup.

*Does code that you don't fully control call Claude for a single customer?* Use that customer's own OAuth access token. An agent's sandbox and a single-tenant deployment are typical cases. Every linked customer has such a token, and it can bill that customer and nobody else, so a bug or a leak in the calling code is limited to one customer's bill.

*Which endpoint does the request go to?* A customer's access token is accepted only here:

- `/v1/messages`
- `/v1/chat/completions`
- `/v1/messages/count_tokens`
- the Models endpoints

Anything outside that list goes out as your operator service account.

*Who pays for the request?* When you pay, send it as your operator service account, whatever the endpoint. Requests that use billable code execution belong in this group, because they can't bill a customer.

*Do you need to mark the request as customer-billed?* With the customer's access token on `/v1/messages` or `/v1/chat/completions`, you don't. The token is enough to bill the customer, so the `anthropic-user-profile-id` header and `billing_policy` can be left out.